**Claude Code says "Agent terminated early due to an API error". Did my subagent crash?**

The subagent, a helper agent that Claude delegated a task to, had an API request fail terminally, so it stopped before finishing its work. Typical causes are a usage limit being reached or the retries for a server error running out. The message looks like this, with the actual cause after the colon:

```text
Agent terminated early due to an API error: <error detail>
```

You only get this message on Claude Code v2.1.199 or later. Before that version, the API error text was returned to Claude as if it were the subagent's result.